Enterprise Frontier Safeguards comes with three limits that eligible organizations on Claude Platform on AWS must respect during the beta. First, EFS is for the organization's internal use only, unless Anthropic approves the company to offer EFS to its customers. Second, an organization that has HIPAA readiness turned on can't get it. Third, some Anthropic access programs can't be combined with it, so your Anthropic account team or Anthropic support needs to hear which programs your organizations use.